**Q: We bumped anthropic-sdk-java to 3.27.0 and now an internal helper jar throws `ClassCastException` when it looks at why a beta message stopped. We never touched that jar. What happened?**

The jar was most likely compiled against an older SDK. In Anthropic Java SDK 3.27.0 (2026-12-22), `stop_details` in the beta types became a union, meaning a value that can be one of several types, and `stopDetails()` on beta messages began returning `BetaStopDetails`. Any library built against an earlier version that reads `stopDetails()` on a beta message can throw `ClassCastException`.

Rebuild the helper library against the new version. While you're in there, make sure its code checks which type the stop details hold before it reads a refusal's fields, because the value is no longer always a refusal.